**Length and tone in earnings-preview-single**

The writing guidelines of earnings-preview-single, a skill in the S&P Global plugin of Anthropic's financial-services repository, set the style of its earnings report. Emojis are banned everywhere, because the report is a professional research document. The target length is 4-5 printed pages, bullets replace paragraphs wherever possible, and anything that feels long is cut. The tone follows sell-side equity research, which the skill describes as "analytical, direct, data-driven."